Oluwaseun maintains a nightly job that changes tasks in Linear, and he wants to know how the job can tell whether each change actually went through.

Writes in the Linear GraphQL API are mutations. As the linear-api skill's reference in Anthropic's claude-tag-plugins repository describes them, mutations take an `input` object and return a payload of the form `{ success, lastSyncId, <object> }`, where the last part is the object concerned. The reference's instruction is direct: "Always check `success`."

For a mutation such as `commentUpdate(id, input: {body})`, the new text travels inside `input`, and the payload carries `success` and `lastSyncId` alongside the object. Oluwaseun selects `success` in every mutation his job sends and reads its value before treating the change as done.